**What a server lists for each skill it serves**

Every file in a skill, each paired with its SHA-256 digest: that is what a Model Context Protocol (MCP) server should list when it serves the skill to Claude Code. The listing covers all of the skill's files, with none left out. Server authors should confirm this before they start serving a skill, and the MCP Skills extension is the specification that describes how the listing is done.